An IT technician is setting up shared laptops for a hack day. He notices that Anthropic's Claude Managed Agents examples include scripts that imitate command-line tools, and he wonders whether these sample files reach out to outside services.

Anthropic's overview of `managed_agents/example_data/`, in the claude-cookbooks repository, says that everything in that directory runs offline, with one exception. The mock CLIs, stand-ins such as the mock `gh` script in `orchestrate/`, read and write local JSON instead of making network calls. The test runners are just `python3 -c` invocations. In the overview's words, "nothing here phones home."

The exception is in `agent_log_review/`, the fixture for `CMA_agent_security_review.ipynb`. The review itself, Part 3 of that notebook, is the only part of it that calls a model. Parts 1 and 2 run offline.